**Q: Am I right that the alternatives check in `/pre-meeting` ignores the quarterly or annual review period?**

Yes. In the pre-meeting skill of Claude for Financial Advisors, the held-away alts check is a read sent to a connected alternative-investments platform such as CAIS, iCapital or Addepar. It has no review window, because it reads holdings as they stand. Its schema, the set of fields the read is asked to fill, has three entries:

1. How many alternative investment positions are held for the household.
2. The platform's own total value for those positions, with the as-of date of each figure.
3. Upcoming capital calls, each with its amount and due date.